**Q: Our memory store has gotten pretty nested, and when I list it in Terraform I get everything at once. Can I see just one level, like opening a folder?**

Yes, with the `depth` argument of the `anthropic_beta_bedrock_memories` data source in the Anthropic Terraform provider. It controls how far below `path_prefix` the listing goes. You are seeing everything because `depth` defaults to `0`, which lists every memory below the prefix. Pass `1` to list only the direct children. Memories that sit deeper are then grouped into items whose `type` is `memory_prefix`.

```hcl
data "anthropic_beta_bedrock_memories" "one_level" {
  memory_store_id = "memstore_..."
  path_prefix     = "/notes/"
  depth           = 1
}
```